To carry state between sessions, a Claude agent can record what it did, what comes next, and reminders in freeform notes:

```text
// Progress notes (progress.txt)
Session 3 progress:
- Fixed authentication token validation
- Updated user model to handle edge cases
- Next: investigate user_management test failures (test #2)
- Note: Do not remove tests as this could lead to missing functionality
```

Test status goes in a structured companion, with entries like `{ "id": 1, "name": "authentication_flow", "status": "passing" }` in a `tests` array. A status is `passing`, `failing` or `not_started`, and counts appear under `total`, `passing`, `failing` and `not_started`. The companion file is `tests.json`.